**My deploy script searches the Claude Enterprise MCP tunnel client's log right away and fails the job when nothing comes back. Too strict?**

Yes. If the search returns no log lines in the first seconds, the next step is to run it again. On Docker Compose, this is the search, run in the install's deployment directory:

```bash
docker compose logs tunnel-client | grep -E "relay authenticated|at capacity"
```

The line you're waiting for, `relay authenticated`, shows that Anthropic accepted the tunnel's connect token. Have your script repeat the search before it reports a failure. If there is still no `relay authenticated` line after the repeat, treat it as a real problem and follow the troubleshooting case "The tunnel client never connects." The same retry applies to the Helm version of the search.